**Q: I've connected to Zoom's RTMS signaling WebSocket and sent my handshake. How do I find out where the actual media server is?**

The address arrives in the handshake response. The RTMS lifecycle guide in the partner-built Zoom plugin (in the anthropics/knowledge-work-plugins repository) identifies that response as `msg_type: 2` on the signaling socket. Check `status_code` before anything else. Zero means success, and the media server URL is at `msg.media_server.server_urls.all`. Any other status code means the handshake failed, and the guide's example logs it.

```javascript
case 2:  // Handshake response
  if (msg.status_code === 0) {
    const mediaUrl = msg.media_server.server_urls.all;
    connectToMediaServer(mediaUrl);
  } else {
    console.error('Handshake failed:', msg.status_code);
  }
  break;
```

Here `connectToMediaServer` opens the second WebSocket, the one that carries the media data.